**Server-side fallback: its trigger and its exclusion**

Fallback on the Claude API gets an answer from another model after a safety classifier's refusal, which is a 200 response with `stop_reason: "refusal"`. Nothing else triggers it. A 400 error from input or copyright validation doesn't, and neither does a 429, 529, or 500 error for a rate limit, an overload, or a server error. Even among classifier refusals there is a limit: server-side fallback doesn't retry a refusal whose category is an excluded one.